An aquarium's maintenance assistant should read water quality for every tank through a `get_tank_reading` tool. The developer can't picture when the aquarium's own server gets involved if Claude is the one writing the script.

Programmatic tool calling, which needs the code execution tool at `code_execution_20260120` or later and a supported model such as `claude-opus-5-6`, follows five steps on the Claude API:

1. Claude writes Python that calls `get_tank_reading` as a function, possibly many times.
2. Code execution runs that Python in a sandboxed container.
3. At a tool call, execution pauses and the API returns a `tool_use` block.
4. The developer's server supplies the tool result and the code resumes. The intermediate result isn't loaded into Claude's context window.
5. When all code execution is done, Claude receives the final output and carries on with the task.

The aquarium's server acts at step 4.